At a hotel's front desk, the assistant checks room availability in nearly every conversation, while its 120 other functions for spa bookings, laundry and shuttles come up rarely. The developer, using `claude-sonnet-5-6`, wants availability ready from the first message and the rest fetched when needed.

Claude Platform's tool search tool produces this split. With it enabled, Claude's context initially holds only the search tool and any non-deferred tools, meaning those without `defer_loading: true`. When Claude needs additional tools, it searches for them with the search tool.

The developer puts `{"type": "tool_search_tool_bm25_20251119", "name": "tool_search_tool_bm25"}` and the availability function in `tools` without the flag, and adds `defer_loading: true` to the others. A guest's shuttle question then leads Claude to search first. All definitions are still sent in each request. Tool search runs on Claude 4.5 and later models.